**Pre-launch checklist for a Claude Platform OAuth billing integration**

Work through these items before customers see the approval page. They cover billing connections; sign-in requests have their own scopes, tokens and claims, which take precedence where they differ.

**1. Accept the beta terms.** Claude Platform OAuth is prerelease software, classed as a Beta Service. Your agreement with Anthropic (the Commercial Terms of Service, for example) and the Service Specific Terms govern it. Endpoints, parameters and behavior can change while the beta lasts, and it might not be suitable for production use.

**2. Configure both hosts.**

| Purpose | URL |
| --- | --- |
| Approval page | `https://auth.claude.com/oauth/authorize` |
| Pushed authorization request (PAR) | `https://auth.claude.com/v1/oauth/par` |
| Tokens | `https://auth.claude.com/v1/oauth/token` |
| Revocation | `https://auth.claude.com/v1/oauth/revoke` |
| User profiles and requests that bill a customer | `https://api.anthropic.com` |

Only the approval page lacks the `/v1` prefix among the four `auth.claude.com` paths.

**3. Inspect what your HTTP client sends.** For the PAR, token and revocation endpoints, confirm three things:

- The `Content-Type` header agrees with the body, which may be JSON or `application/x-www-form-urlencoded`.
- No credential appears in the URL query string, because `auth.claude.com` rejects credentials placed there.
- No HTTP Basic `Authorization` header goes out. The server ignores credentials in it, and the PAR endpoint can refuse the request outright.

**4. Verify the values in the PAR request.**

- `redirect_uri` is identical to a URI registered on the app and is no longer than 2,048 characters.
- `scope` is either `billing:attribution` or `billing:attribution offline_access`.
- `state` is freshly randomized, used once, at most 2,048 characters long, and compared on the callback.